If Claude Code v2.1.337 or later keeps asking for approval or denying actions in auto mode because an LLM gateway blocks the server-side checks, begin by getting the gateway to let those checks through. Next, clean up two environment variables: drop `CLAUDE_CODE_AUTO_MODE_SERVER=0` wherever you set it, and drop `CLAUDE_CODE_DISABLE_EXPERIMENTAL_BETAS=1` unless your gateway requires it. Finish with a restart of Claude Code, since running `/clear` won't do the job.